**I assumed that running any gateway in front of Claude Code means curating a list of permitted beta headers. Do I have to do that for the Claude apps gateway, and does it give us every optimization?**

There is no list to maintain. The Claude apps gateway, a self-hosted service between Claude Code and your model provider, delivers whatever `anthropic-beta` values the Claude Code CLI sends to every upstream provider, so operators keep no beta allowlist.

That pass-through doesn't unlock everything, though. First-party-only optimizations, such as global cache scope and token-efficient tools, are unavailable through the gateway. The reason lies in the client: the Claude Code CLI doesn't enable those optimizations on sessions connected through the gateway.